# Three Meanings of a Path in the Anthropic `ant` CLI: A Reference Card

`ant` is Anthropic's command-line client for the Claude API. It builds requests from flags and from a JSON or YAML body on stdin, and a file path behaves differently depending on where it is written.

**1. A string beginning with `@` means "insert this file."** The rule applies in stdin bodies and in structured flag values, which are flags that take relaxed YAML or JSON. `ant` swaps the string for the contents of the named file. Put quotes around the reference:

```yaml
system: "@./prompt.txt"
```

Text goes in as text, while a binary file is base64-encoded without being asked. Two prefixes override that automatic choice:

| Prefix | Result |
|---|---|
| `@` | automatic, with base64 for binary files |
| `@file://` | forced text |
| `@data://` | forced base64 |

**2. A string beginning with `\@` means "a real at-sign."** Some values start with `@` and name no file, such as a team handle. In a stdin body or structured flag value, write the leading character as `\@`, and leave the string unquoted or use single quotes:

```yaml
name: '\@docs-helper'
```

The escape also matters when a body can hold text you don't control. An unescaped leading `@` there makes `ant` send the named local file. In a JSON body the escape is written `\\@`.

**3. A bare path goes to flags built for files.** Where a flag natively expects a path, no `@` is needed:

```sh
ant files upload --file ./handbook.pdf
```

Two places fall outside the first rule: plain scalar flags, where `@path` is not reliable, and some nullable strings nested in an object of a stdin body, where the path is sent as text.